The page at platform.claude.com/settings/organization shows a Claude Console organization's ID. That ID is the value to add to `SELF_HOSTED_AGENT_PROXY_EXTRA_ALLOWED_ORG_IDS`, the environment variable that tells Claude Code's self-hosted Agent Proxy which other organizations' API keys programs in sessions can use. Listing an organization doesn't make every call succeed: some calls with its key can still fail. A program that needs those calls should run outside the session. List only organizations you control, because any session behind the proxy can send them data.